**Q: "Default-FAIL contract": what is it, which files, and what's the SDK version?**

In anthropics/cwc-long-running-agents, the Default-FAIL contract is the rule that every criterion starts as `false` and the agent can't mark it passing without opening evidence first. Two scripts implement it in Claude Code: `hooks/track-read.sh` and `hooks/verify-gate.sh`. Enforcement is by hook, so the rule does not rest on instructions in a prompt. On the Agent SDK, the equivalent is a `PreToolUse` callback. The repo is an unmaintained event demo, and the README calls this shipped hook intentionally simple, with comments in `verify-gate.sh` covering the gaps a production version would close.